After an acquisition, the founders of a screenplay-feedback service moved on, their mailboxes were closed, and the files reporting one studio's flagged conversations piled up unread. The new owner asks what could happen to the studio and whom to call.

Those files are Safety Cases. Under Enterprise Frontier Safeguards (EFS) on Amazon Bedrock, automated review places a Case in the bucket under `review-cases/` when it finds possible misuse, and whoever holds the bucket should respond within 7 calendar days. If an end customer's Cases go unanswered and Anthropic can't reach the platform, that end customer might lose access to the models that EFS covers. Both conditions are in play here.

If the studio does lose access, the platform asks for it back through its Anthropic account team. The new owner can reduce the risk by staying reachable and by assigning someone to answer Cases.